A developer is writing help-center text for a recipe-scaling app used by restaurant groups. The draft says, "Once you pay through your own Claude organization, all of your organization's settings carry over to requests from our app."

That sentence is wrong for Linked billing, the Claude Platform OAuth beta feature that lets an app bill Claude API usage to a customer. Four customer-side settings have no effect on requests billed this way: zero data retention (ZDR), a business associate agreement (BAA), customer-managed encryption keys (CMEK), and the IP allowlist. The requests run inside the app owner's organization, where the owner's retention and encryption keys apply. The corrected article should list those four exclusions by name. It can add that two customer settings do take effect: the spend cap set for the app and the organization's monthly spend limit.